**Round log: when the analyzer proposes nothing**

This entry comes from a hill-climbing loop on a Claude-powered invoice-extraction app, where each round changes the app and reruns a fixed eval. The numbers are illustrative.

*Target:* accuracy, higher is better. *Noise floor* (the score's chance movement): about ±4 points. *Train split:* 50 cases.

*Analysis.* The analyzer subagent pulled the lowest-scoring train cases and two top scorers for comparison. Its task was to identify the single behavior that most often costs accuracy and to return one unified diff whose hunks all address it. The most common behavior was misreading totals that span two pages.

*Ceiling.* Three cases show that behavior, and each loses half its credit, for 1.5 cases out of 50, or 3 points. A fix cannot win back more than the affected cases currently lose, so 3 points is the upper bound.

*Analyzer verdict.* A perfect fix would still sit inside ±4, so the analyzer said so and submitted no diff, which is the expected response in this situation.

*Decision.* No single behavior costs enough to clear the floor, so the loop treats the round as a stall. Padding the patch to make it look larger is ruled out. The next action is to categorize the failures.

*Status message to the user.* "The largest failure behavior is worth at most 3 points against a noise floor of about 4. I'm categorizing the remaining failures now. More reps per case or more cases would lower the floor. Do you want to add either?"